**In my Rust service I detect Claude API rate limits by turning the error into a string and searching it for "rate limit". A reviewer flagged it. What's the right way?**

Your reviewer is right: with the Claude API Rust SDK, never branch on the error message text. Use the typed information instead. A failed call returns `anthropic::CallError`, an enum with variants such as `CallError::Api` and `CallError::Timeout`. Match on the variant first. For `CallError::Api`, call `kind()` on the inner error and compare it with an `ApiErrorKind` value. Your rate limit check becomes a match arm with a guard:

```rust
Err(CallError::Api(error)) if error.kind() == ApiErrorKind::RateLimit => {
    eprintln!("Rate limited: {error}");
}
```

Import both types with `use anthropic::{ApiErrorKind, CallError};`. Printing the message for a log, as this arm does, is fine.